Hesitation, bottlenecks, contradicted decisions, prolonged disagreements and abandoned initiatives were among the symptoms that community interviews and feedback revealed in Model Context Protocol (MCP) groups. Working groups could not always tell whether a decision was theirs or required approval from Core Maintainers, one of MCP's org-wide contributor roles. Meetings could contradict earlier ones with no clear process to resolve the conflict, and stuck groups had no clear way forward. These three problems, named unclear authority, inconsistent decision-making and missing escalation paths, helped motivate SEP-2149, a Specification Enhancement Proposal created 2025-01-15 and since made Final.